An engineering manager planning next year's roadmap worries that each new model release will force her team to rebuild the code that sends requests to the AI provider. She looks for someone running a large service who has been through upgrades. Chris Rohlfs, Staff Data Scientist for AI Trust, Safety, and Quality at MagicSchool, a K-12 AI platform built with Claude, addressed this in a Q&A with Anthropic. He said MagicSchool feels and appreciates Anthropic's leadership in API design, the API being the interface through which its software talks to the models. "When Anthropic upgrades its models, we don't have to rearchitect how we talk to them. Everything just works the same way," Rohlfs said. He explained why it counts for MagicSchool: that kind of stability matters a lot when a company is running millions of classroom interactions a week.